After a key rotation, a marketing operations lead needs his terminal tool to use the new database API key, and he has been handed one in a newer format than before.

The QuickDesign CLI (`@quickdesign/cli`) reads the Supabase API key from `QUICKDESIGN_SUPABASE_ANON_KEY`. It accepts both the legacy anon JWT and the new `sb_publishable_...` key, so either format works. The key serves two purposes: token refresh, and the `design` subcommands. Those subcommands call PostgREST, the REST interface to the database, directly, and row-level security (RLS) scopes the data to the user.

A production default ships in the `quickdesign` binary. To override it, he can set the variable or save the key in the config file:

```bash
export QUICKDESIGN_SUPABASE_ANON_KEY="<your supabase anon key>"
# or
quickdesign auth config set supabase_anon_key <key>
```